The `docket-watcher` README, covering a Claude Managed Agent template in Anthropic's anthropics/claude-for-legal repository, tells deploying teams to configure jurisdiction rules before production use. The deadline-mapper, the component that applies those rules to filings, should be given a local-rule table for every court in the portfolio. The README notes that federal rules can be encoded once, while state trial courts and individual judges are "where the landmines live."